On her first afternoon adding video calls to a veterinary supply shop's site, Grace hits an install error, then an unstyled interface, then a call that won't connect. She wonders whether these failures are known.

They are. The ui-toolkit skill of the partner-built Zoom plugin in Anthropic's knowledge-work-plugins repository lists five common problems with the Zoom Video SDK UI Toolkit: the React 18 peer dependency error, an invalid JWT token, CSS not loading, components not showing, and session join failures. For these it points to the file `troubleshooting/common-issues.md`.

The skill gives starting points too. For a `peer react@"^18.0.0"` error, it says to use the React version required by the installed UI Toolkit package. When a session is not joining, it says to check JWT authentication, the server-generated token, which it calls the most common issue.